Section 9.4.7, Sub-Group Analyses, belongs to FDA-Clinical-Protocol-Template.md, an asset of the clinical-trial-protocol skill in Anthropic's anthropics/healthcare GitHub repository. The template is a suggested format for NIH-funded Phase 2 and 3 trials run under an FDA Investigational New Drug (IND) or Investigational Device Exemption (IDE) application. Under 9.4.7, the protocol describes how the primary endpoint and the secondary endpoint(s) will be analyzed by age, sex, race/ethnicity or other demographic characteristics. If such analyses are not warranted, a justification is given instead, for example a study intervention only for use in men or children.